**Ready-made Claude setups for business functions**

Someone working in finance, HR, legal, design, sales, marketing, operations, engineering, or data analysis can start from a package that already holds skills and connectors suited to that function. Not all such packages come from Anthropic. Intuit QuickBooks in Claude and Salesforce in Claude, for example, are partner-built and carry skills and connectors of the partner's own. These packages belong to Claude's plugin library, which keeps growing, and GitHub hosts the complete set of plugins that Anthropic built.